**Lint rules for Claude Managed Agents configuration changes**

A continuous-integration job can compare a proposed change with the stored agent before anything is sent. These rules target Managed Agents (beta) agents whose `multiagent_20261001` block controls dynamic workflows, the runs that an agent starts for work with many pieces.

**L1, error: `ant__` tool left in place.** The stored agent has a custom tool whose name starts with `ant__`, and the update doesn't send `tools` free of such names. That is the only kind of update this agent accepts, so the rename or removal belongs in the same `agents.update()` that turns workflows on.

**L2, error: `ant__` tool on a session's agents.** Inspect the session's agent after any overrides, every agent in its roster (the agents it delegates to), and every agent in `workflows.predefined_agents`. One such custom tool on any of them makes creation of a new session fail with a 400. Sessions already in existence go on.

**L3, error: nested `multiagent`.** A roster entry or a `workflows.predefined_agents` entry points to an agent that has `multiagent` set. Either type disqualifies it from both places.

**L4, warning: shorter list.** The update's `predefined_agents` lacks an entry that the stored list has. A list that is sent overwrites the stored one, so the missing agent is dropped.

**L5, warning: bare re-enable.** A member moves from `disabled` to `enabled` without `inline_agents` and `predefined_agents`. Sending a `type` that differs from the stored one replaces the member whole, so both fields should travel with it.

**L6, warning: block type changes.** The `multiagent` block's own type differs from the stored type. Nothing is merged in that case: the block that is sent replaces the whole stored block.